**Troubleshooting: no `anthropic_access` events appear**

*Symptom:* Access Transparency, the feature that records views of your data by Anthropic personnel, should be active, yet the Compliance API Activity Feed shows no `anthropic_access` activities for some Claude Platform traffic.

**No person viewed the content.** These events stand for human access only. Automated work such as model serving, safety classification and abuse detection never writes one, so heavy API traffic does not by itself produce entries.

**The workspace isn't included.** Access Transparency can be on for only some workspaces, and the remaining ones then get no records. Enablement by Anthropic at the organization level is what covers every workspace.

**The data is in customer-owned storage.** On Claude Platform (the Claude API), Access Transparency has no record for data kept there.

**The workload uses an uncovered API.** Coverage stops where zero data retention (ZDR) stops. Content in the Message Batches API, the Files API or an Anthropic-hosted stateful application is outside it.

**The action came from your own side.** When your service calls the API, an admin changes a setting, or an auditor reads from the Compliance API, Access Transparency records nothing. Standard Activity Feed event types cover those actions, so search for them there.

**The Compliance API is off.** Events are received through that API. Turn it on for the organization and create a key, then read the Activity Feed.